**We strip beta headers at our proxy as a matter of habit and forward the JSON body as is. I figured the Claude API would just ignore a setting whose beta isn't on. True?**

Not for `thinking.block_binding`. If your proxy removes the `thinking-binding-controls-2026-08-01` beta header and still forwards that setting, the Claude API returns a 400 error for the request.

The setting belongs to preserved thinking, where a prefix check can reject thinking whose earlier conversation has changed. Callers need both the setting and the beta to choose `"drop_block"`. Change your proxy so that it passes the `anthropic-beta` header and `thinking.block_binding` through as the caller sent them.